**curl example for creating a memory?**

*Just want a working command for the Claude API, headers included. I don't know which beta header applies.*

The beta header for this call is `anthropic-beta: agent-memory-2026-07-22`. The command below calls the Claude API's Create a Memory endpoint, with `$MEMORY_STORE_ID` holding the store's `memstore_...` ID and `$ANTHROPIC_API_KEY` holding your key:

```bash
curl https://api.anthropic.com/v1/memory_stores/$MEMORY_STORE_ID/memories \
    -H 'Content-Type: application/json' \
    -H 'anthropic-version: 2026-10-21' \
    -H 'anthropic-beta: agent-memory-2026-07-22' \
    -H "Authorization: Bearer $ANTHROPIC_API_KEY" \
    -d '{
          "content": "content",
          "path": "/P"
        }'
```

Replace `content` with your UTF-8 text and `path` with something like `/projects/foo/notes.md`. Create operations default to `view=basic`, so expect `content` to be `null` in the response unless you add `view=full` as a query parameter.